A contractor named Wen inherits a Model Context Protocol (MCP) server for a bike rental company. The client's model asked the server to run one lookup, and Wen needs to hand back that one answer in the right shape.

This server relies on MCP sampling, where a server obtains model generations through the client. For a single tool result, a valid message has the role `user` and sets `content` to one block, with no surrounding array:

```json
{
  "role": "user",
  "content": {
    "type": "tool_result",
    "toolUseId": "call_123",
    "content": [{ "type": "text", "text": "Result data" }]
  }
}
```

The `toolUseId` repeats the `id` of the model's tool use, and the inner `content` array carries the output. Because sampling is deprecated as of protocol version 2026-07-28, this existing server SHOULD migrate to integrating directly with LLM provider APIs, and Wen SHOULD NOT adopt sampling in new work.